Ctrl+B in Claude Code sends a running subagent to the background. A subagent is an isolated Claude instance handling a delegated task, and Anthropic suggests the shortcut for when one is taking a while. The conversation can continue while the subagent runs, and its results surface automatically once it finishes. The `/tasks` command shows anything running in the background.